**Case study: a contract router that counts each PDF once for six Claude models**

A document service routes incoming PDFs among Claude Fable and Claude Mythos models by size. Its first version called the Claude API's token counting endpoint once per candidate model. The team cut that to one call after confirming that Claude Fable 5.2, Claude Mythos 5.2, Claude Fable 5.1, Claude Mythos 5.1, Claude Fable 5 and Claude Mythos 5 share a tokenizer, the one introduced with Claude Opus 4.7. A prompt counts identically on all six.

The router reads each file locally, because this endpoint supports neither `url` nor `file` sources for a `document` block. PDFs must arrive as base64 and meet the same PDF requirements as in the Messages API. The Python SDK code takes the model as a parameter:

```python
import base64
import anthropic

client = anthropic.Anthropic()

with open("/path/to/document.pdf", "rb") as pdf_file:
    pdf_base64 = base64.standard_b64encode(pdf_file.read()).decode("utf-8")

def count(model):
    response = client.messages.count_tokens(
        model=model,
        messages=[
            {
                "role": "user",
                "content": [
                    {"type": "document", "source": {"type": "base64", "media_type": "application/pdf", "data": pdf_base64}},
                    {"type": "text", "text": "Please summarize this document."},
                ],
            }
        ],
    )
    print(response.json())

count("claude-fable-5-2")
count("claude-opus-4-6")
```

The same request shape works with `model="claude-opus-5-6"`.

The second call exists because some contracts still went to Claude Opus 4.6, which predates Claude Opus 4.7. One engineer suggested converting between the two with a fixed 30 percent. The team declined: counts on the six models run roughly 30 percent higher than on models before Claude Opus 4.7, but the exact increase depends on the content. They counted the same request under the current model and under the target model, then compared the two `input_tokens` values for their own contracts.